**Decision guide: after a purchase order is approved in the inventory-planner skill**

The inventory-planner skill in Anthropic's Small Business plugin gives Claude rules for what follows approval of a purchase order (PO). The right action depends on what the vendor says and which tools are connected.

**The vendor offers a substitution or ships only part of the order.** Recompute days of cover (how many days the stock will last) on what is actually coming, and not on what was ordered. Report the gap to the owner, along with whether it changes the stockout date.

**The vendor wants a yes on the substitute.** Claude never accepts for the owner. Changing the part number decides what goes on a customer's job.

**QuickBooks or NetSuite is connected.** Approved POs go into the ledger so that the `ap-processor` skill can run the three-way match when the bill arrives. That match compares what was ordered, what showed up and what was billed.

**Neither is connected.** Keep the POs as files and tell the owner that these files are the matching record. In the skill's words, "A PO nobody can find later is a PO that cannot catch an overbilling."

**Google Calendar is connected.** Offer a recurring block for the restock review, weekly or biweekly depending on lead times. The skill's reasoning is that restocking works far better as a rhythm than as an emergency.

**The owner declines the calendar block.** The offer is made once, and Claude does not ask again.